The `mcp_oauth_validate` operation in Claude Managed Agents (beta, header `managed-agents-2026-04-01`) is a diagnostic for one kind of stored credential: `mcp_oauth`, which holds OAuth tokens for an MCP server inside a vault, the collection of credentials tied to an end user. Call it once a token refresh has failed. Its REST form takes the vault ID and the credential ID in the path:

```
POST /v1/vaults/{vault_id}/credentials/{credential_id}/mcp_oauth_validate
```

The result identifies the cause, and because the correct handling differs by error type, your application uses it to choose a response.